**Why a long-running agent on Claude Sonnet 5.5 costs less**

Tomás runs operations at a logistics firm, where an agent built on Claude Sonnet 5.5 works through conversations that last many turns. A colleague told him one line item had been halved, and he wonders whether his whole bill will fall by half too.

Anthropic's estimate is smaller than that: Claude Sonnet 5.5 runs around 20% cheaper on most agentic work. What was halved is the price of prompt cache reads, meaning tokens read back from the cache, which dropped from $0.20 to $0.10 per million tokens on this model.

Anthropic explains that long agent conversations read from the cache on every turn, which is how a cut to this one rate lowers the overall cost. For planning, Tomás can use about 20% as Anthropic's approximate figure, remembering that it covers most agentic work and not all of it.